**Q: `--workspace-id` versus `--google-cloud-workspace-id` in `ant`: aren't they aliases? I've been typing the shorter one.**

They are different flags, and only the longer one is right for Claude Models on Google Cloud (Anthropic managed). The short `--workspace-id` makes the `ant` CLI send a header that this platform refuses. Its environment counterpart, `ANTHROPIC_WORKSPACE_ID`, has the same effect and must be unset.

Give the workspace with `--google-cloud-workspace-id` or with the matching variable:

```bash
unset ANTHROPIC_WORKSPACE_ID
export ANTHROPIC_GOOGLE_CLOUD_WORKSPACE_ID="wrkspc_..."
```

On this platform the workspace ID is part of the request URL and doesn't belong in a header. Run `ant` 1.43.0 or later, since versions before 1.39.0 ignore the Google Cloud settings and may send requests to the Claude API.